**Is it all environment variables or all code?**

*I was told that once you set any property on the Anthropic C# SDK client by hand, you have to configure everything by hand. We keep most settings in the environment. True?*

No, a combination of the two approaches is supported. The plain constructor is configured from three environment variables, `ANTHROPIC_API_KEY`, `ANTHROPIC_AUTH_TOKEN` and `ANTHROPIC_BASE_URL`:

```csharp
AnthropicClient client = new();
```

Manual configuration assigns properties in the initializer:

```csharp
AnthropicClient client = new() { ApiKey = "my-anthropic-api-key" };
```

The three variables correspond to the properties `ApiKey`, `AuthToken` and `BaseUrl`, in that order. You can rely on the environment alone, on properties alone, or mix them, for example by setting the key in code and leaving the base URL to `ANTHROPIC_BASE_URL`.